Steering the shape of a response can be done with a tag as well as with a description. Say you want the prose parts of an answer from a current Claude model, such as a Claude 4.6 or later model or Claude Haiku 4.5, to come out as flowing paragraphs. Add the line "Write the prose sections of your response in <smoothly_flowing_prose_paragraphs> tags." to your prompt. A tag used this way to signal the wanted format is called an XML format indicator.